**Stopping a plugin review before anything is published**

Suppose a plugin has been submitted to Anthropic's directory, is still in review, and has never had a published version. The developer can end the process so that scanning stops, review stops, nothing gets published, and the entry disappears from their list. To do this, open the plugin from **Submissions** in the developer portal at claude.ai/directory/manage, look in the page header or on the **Settings** tab, and select **Withdraw submission**. A plugin that is already live uses **Delist plugin** instead.